Running Claude on Amazon Bedrock, Google Cloud Vertex AI, or Microsoft Foundry draws nothing from a Claude subscription's Claude Platform credit. The same is true of an interactive Claude Code session (terminal, IDE, desktop, or web), of extra usage in Claude, Claude Code, or Claude Cowork, and of third-party app usage billed through linked billing. None of these is covered by the monthly API credits that come with Max, Ultra, and Team plans.